**Q: New to MCP here. My tool needs the user to hand it a file, and I'd love for the app to pop up a normal "choose file" dialog. Is anyone working on that?**

The File Uploads working group of the Model Context Protocol (MCP) is working on this problem. It focuses on declaring file inputs for tools and for elicitation, with the aim that hosts can offer native file pickers like the dialog you describe. Den Delimarsky leads the group, and its Discord channel is `#file-uploads-wg`. Don't confuse it with the similarly named Filesystems working group, which deals with aligning MCP Resources with general filesystem semantics rather than with file inputs and pickers.